**Worked example: matching a request to the Brandfetch plugin**

Suppose a Claude user needs two things for a product update: a short slide deck and an email announcing it. Both should resemble the company's own material. Brandfetch, a plugin in the Claude marketplace, is meant for this kind of job, since its purpose is to make what Claude creates look and sound on-brand.

**Step 1: check the output types.** The plugin's marketplace listing says that Claude can generate decks, emails, and assets with it. The deck and the email in this request are both on that list.

**Step 2: check what brand information arrives.** The listing states that Brandfetch brings a brand's full identity into the conversation and names the parts as logos, colors, fonts, and voice. For the deck, the logos, colors, and fonts bear on how the slides look. For the email, the voice bears on how the text reads. The listing describes the result as grounded in how a company actually looks and talks.

**Step 3: know the tools the plugin adds.** Brandfetch provides six tools for Claude:

- `brand_search`
- `build_logo_urls`
- `enrich_transaction`
- `get_asset_base64`
- `get_brand`
- `get_brand_context`

**Step 4: find the plugin.** The listing is at claude.com/marketplace/plugins/brandfetch, where an "Add to Claude" link appears beneath the plugin's name and tagline.